**Where's the switch for cache diagnostics? And can I send it on, say, every fifth turn only?**

The switch is the `diagnostics` object in the request itself. Cache diagnostics on the Claude API works by comparing a new request with a lightweight fingerprint of an earlier one, and the API stores that fingerprint, keyed by the response `id`, only for requests that include `diagnostics`. For a request that omits the object, nothing is stored.

That is why sampling every fifth turn works against you. If turn 4 left the object out, there is no fingerprint under turn 4's response `id` for turn 5 to be compared against. Include `diagnostics` on every turn so that each response leaves a fingerprint for the next request to reference.